When a product changes, some documentation pages fall out of date and need fixing. New content may need drafting alongside the code it describes, and sections may need reorganizing as the product grows. A Claude marketplace listing names exactly these three situations, calling its plugin "Perfect for" them. The plugin in question is Promptless, which connects to Claude so that documentation can be searched, read and edited from a conversation.